**Channels and workspaces in the Claude Tag API**

Slack channels and Slack workspaces are the two levels at which the Claude Tag API (beta, Claude Enterprise organizations only) changes how Claude behaves. Claude Tag is Claude serving as a teammate that replies in a thread when mentioned. A channel inherits settings from its workspace, each setting by its own rule. Claude Tag also defines channel and workspace rules, and these cover three topics: setup, removal, and Enterprise Grid.